Two dependencies with the same version number prepare Java code for Claude Models on Google Cloud (Anthropic managed). In Maven they look like this:

```xml
<dependency>
    <groupId>com.anthropic</groupId>
    <artifactId>anthropic-java</artifactId>
    <version>3.27.0</version>
</dependency>
<dependency>
    <groupId>com.anthropic</groupId>
    <artifactId>anthropic-java-google-cloud</artifactId>
    <version>3.27.0</version>
</dependency>
```

Gradle users write `implementation("com.anthropic:anthropic-java:3.27.0")` and `implementation("com.anthropic:anthropic-java-google-cloud:3.27.0")` instead. With either build tool, the project can then use the beta `GoogleCloudBackend`, Java's version of the SDK client for this offering.